# Code Review: A Custom Tool Handler That Runs Too Eagerly

**Context.** This pull request adds custom tools, which the client itself executes, to a Claude Managed Agents (beta) event loop in the Rust SDK. `Event` and `Permission` alias `BetaManagedAgentsStreamSessionEvents` and `BetaManagedAgentsAgentEvaluatedPermission`. `confirm` sends `user_tool_confirmation`, `approve` is the team's approval rule, and `run` executes the tool and reports its output.

```rust
Event::AgentCustomToolUse(call) if call.evaluated_permission == Some(Permission::Ask) => {
    let allowed = approve(&call.name, &call.input);
    confirm(&call.id, allowed).await?;
    if allowed {
        run(&call.id, &call.name, &call.input).await?;
    }
}
```

**Comment 1: `run` is called too soon.** Sending the confirmation is not the signal to execute. Store the call with `approved.insert(call.id.clone(), call)` in a `HashMap`, and run it when the server echoes your decision, with `Decision` aliasing `BetaManagedAgentsUserToolConfirmationResult`:

```rust
Event::UserToolConfirmation(echo) => {
    if let (Some(call), Decision::Allow) = (approved.remove(&echo.tool_use_id), echo.result) {
        run(&call.id, &call.name, &call.input).await?;
    }
}
```

**Comment 2: answered calls are not tracked.** The server's `UserCustomToolResult` can show up ahead of the call that it answers. Keep a `HashSet` named `closed`, and put the guard arm above the other custom tool arms:

```rust
Event::AgentCustomToolUse(call) if closed.contains(&call.id) => {}
Event::UserCustomToolResult(result) => {
    approved.remove(&result.custom_tool_use_id);
    closed.insert(result.custom_tool_use_id);
}
```

The `remove` line also cancels an approved call that is still waiting for its echo.

**Comment 3: `Allow` has no arm.** That is the case where immediate execution is right. Pass `call.name` and `call.input` (a `serde_json::Value`) to the tool, and send the resulting `String` with `BetaManagedAgentsEventParams::user_custom_tool_result(call.id, output)`.

Requesting changes. The `Deny` and unexpected-permission cases also need arms, and neither may run the tool.